**New to Claude's Message Batches API. If I submit a big batch out of nowhere, will the ramp limit reject it? Is each model limited separately?**

Ramp limits, which cap how fast an organization's token usage on a model can grow, don't apply to the Message Batches API. It comes with its own rate limits instead, and these are shared across all models rather than set model by model.

Two of them are worth watching. The first is a requests per minute (RPM) limit to all API endpoints. The second caps how many batch requests, meaning the individual parts of a Message Batch, can sit in the processing queue simultaneously. Spreading your batches over different models doesn't get you extra queue room, since the limits are shared.